An engineer working on a live coding-tutor site in PHP wants to decide for himself which HTTP client carries Claude's streamed answers. He would like to construct it in his own code and hand it over explicitly.

The Anthropic PHP SDK accepts one through the `streamingTransporter` request option. The client must implement PSR-18, the PHP HTTP client standard, and must be able to stream, meaning it returns the response body incrementally. With Guzzle, the setup looks like this:

```php
use Anthropic\RequestOptions;
use GuzzleHttp\Client as GuzzleClient;

$myStreamingClient = new GuzzleClient(['stream' => true]);
$client = new Client(
    requestOptions: RequestOptions::with(streamingTransporter: $myStreamingClient),
);
```

Guzzle's class is imported under the alias `GuzzleClient`, which keeps it apart from the SDK's own `Client`. It is built with `['stream' => true]`, wrapped in `RequestOptions::with(...)`, and passed to the SDK client's constructor as `requestOptions`.